**Q: My understanding was that Anthropic holds a copy of our CMEK key, so reading stored data has no extra network hop. Have I got that wrong?**

Yes. Anthropic keeps no copy of your key, which never leaves your key management service (KMS). With customer-managed encryption keys (CMEK), Anthropic encrypts stored data with data keys, and your key wraps those data keys. Each wrap or unwrap is a round trip to your KMS, and that can add a little latency to reading and writing stored data.

Location plays a part as well. On Claude Platform and Claude Enterprise, Anthropic processes all encryption operations in US regions, so a key outside the US comes at some cost in latency.